The field mapping document produced by the `custom-connector` skill maps a newly connected system onto the consolidated dataset schema of the Claude for Manufacturing plugin, defined in `shared/contracts/consolidated-dataset.md`. Its purpose is that no downstream skill ever has to change in order to read data from the new system. The skill gives its reasoning in one sentence: "A connector that returns data in its own shape has moved the problem, not solved it."